Unsaved changes to memory stores are lost in two situations in self-hosted Claude Managed Agents. The first is deleting a session whose sandbox hasn't saved them yet. The second is the 1-hour limit on Kubernetes and Docker Compose, which stops a sandbox after about 1 hour and continues the turn in a new sandbox that doesn't have those changes. For deletion there is a safeguard: archive the session first, which gives the sandbox time to save.